**Q: I noticed the MCP Connections - Automations.app plugin is marked "Verified" in the Claude marketplace. Does that mean Anthropic wrote it?**

No. Automations.app made the plugin, and the marketplace listing names it as the maker. "Verified" is the plugin's developer tier, and the listing explains the term this way: "Verified plugins come from developers whose identity Anthropic has verified." As defined there, the label concerns who the developer is. For MCP Connections - Automations.app, it tells you that Anthropic has verified the identity of the developer behind this set of 12 MCP connection skills, which remains the work of Automations.app.